**Q: A colleague told me the Bio-Research plugin's standard spectrophotometry table already has columns for both the A260/A280 and A260/A230 ratios. Did she remember that properly?**

She did. The flattening guide of the instrument-data-to-allotrope skill, in Anthropic's Bio-Research plugin, gives a standard column set per technique for converting hierarchical ASM JSON into a flat CSV. The spectrophotometry set has eleven columns, and both `a260_a280_ratio` and `a260_a230_ratio` are among them:

```
sample_id, wavelength_nm, absorbance, pathlength_cm, concentration,
concentration_unit, a260_a280_ratio, a260_a230_ratio,
analyst, measurement_datetime, instrument_serial_number
```

Two columns carry their unit in the name, `wavelength_nm` and `pathlength_cm`, while `concentration` is paired with a separate `concentration_unit`. The set closes with the metadata columns `analyst`, `measurement_datetime` and `instrument_serial_number`.